**How far `defer_loading: true` reaches**

On a Claude API tool definition, `defer_loading: true` has two effects: Claude's context doesn't include the tool, and the prefix check skips it. That check applies on models with preserved thinking, where altering the system prompt, `tools` or an earlier message can invalidate later thinking and produce a 400 error. Both effects end once a message or a tool search result refers to the tool. Up to that moment, a request may add, update or remove the tool freely. From then on, each of those edits is a change.